Aisha already has a script that prints a row of session information at the bottom of Claude Code. Now she'd like issue keys mentioned in the conversation to be clickable too, and she is about to extend the script to hunt for them.

She doesn't need to. Claude Code offers two separate tools here. A custom status line is the right choice for a script-driven row that computes its own content from session data, which is what she has today. Footer badges, configured with the `footerLinksRegexes` setting in user or managed settings, turn IDs from the conversation into links without any script: each entry supplies `type` set to `"regex"`, a `pattern`, a `url` template, and an optional `label`.

The two coexist. Footer badges render alongside a custom status line when one is configured, so Aisha leaves her script unchanged and adds one regex entry.